"Can we take it out for the off-season and put it back in spring?" The developer at a marina-booking company wants Claude to stop calling the berth-reservation service from Slack over winter. The password was added by a colleague, and nobody is sure where else it's written down.

That password lives in a credential on a Claude Tag Bundle, the container for secrets that Claude uses with outside services. The Claude Tag API (beta, Claude Enterprise organizations only) can delete the credential, ending Claude's access within about a minute, but the deletion can't be undone. Adding it again means supplying the secret yourself. Reading the credential first won't recover it, because no response from the API holds the secret. The developer should locate and keep a copy of the password before sending the delete.